**Q: Before I try the portfolio review in Claude for Financial Advisors, I want to confirm something. I believe it saves nothing to BlackRock Advisor Center unless I agree, and that it won't build client proposals. True?**

That is correct. The `portfolio-rebalance-review` skill makes only two writes. One is the saved portfolio that Step 2b builds for the analytics to read. The other is the proposed book that Step 4b saves when you ask for the current-against-proposed comparison. Neither is saved without the advisor's agreement. Saving a standalone portfolio is out of scope, as is every proposal or model write. The skill tells Claude never to offer to build a proposal, save a model, or change anything an advisor would deliver to a client.